`/v1/compliance/apps/chats/{chat_id}/messages` is the path of Get chat messages, a Compliance API endpoint available to Claude Enterprise organizations. Given one chat ID, it returns that chat's content, its attached files and its inline artifacts, which are structured documents Claude generates inside a chat. The call follows List chats (`GET https://api.anthropic.com/v1/compliance/apps/chats`), whose response holds metadata and nothing more, so it is repeated for each chat ID.

```bash
curl --fail-with-body -sS \
  "https://api.anthropic.com/v1/compliance/apps/chats/claude_chat_01H5CWunD7RpVJ5bHa8RCkja/messages" \
  -H "x-api-key: $ANTHROPIC_COMPLIANCE_ACCESS_KEY" \
  -H "anthropic-version: 2026-10-21"
```